`data` and `next_page` are the two top-level fields in the JSON object that the Claude API's Get Artifact Activity endpoint (`GET /v1/organizations/analytics/artifacts`) returns with HTTP 200. `data` is an array of artifact activity rows for the requested UTC day. `next_page` is a string cursor or null. An ungrouped query returns every row at once, so its `next_page` is always null. Only queries that use `group_by[]` paginate, and for those the cursor is passed back in the `page` query parameter to fetch the next page.